**Keeping Claude's file reads inside your working directories**

Claude may open a file located elsewhere on your machine without asking first. That is standard behavior for Claude Code in auto mode, where a classifier model rather than you reviews actions: reads beyond the working directories proceed unprompted, except for files that sit on network paths. If you would rather have Claude's file tools turn down such reads, give `permissions.blockReadsOutsideWorkingDirectories` the value `true`.